**Q: How do I send `ant` CLI requests to another API host? Env var or flag?**

Either works. Export `ANTHROPIC_BASE_URL`, or pass `--base-url` on the command:

```bash
export ANTHROPIC_BASE_URL=https://api.example.com
ant models list

ant models list --base-url https://api.example.com
```

One exception applies to the environment variable. In the latest version of `ant`, the Claude Platform CLI disregards `ANTHROPIC_BASE_URL` for requests where you pass `--profile` (which selects a named, stored sign-in) and don't pipe a key or token to the command. If you combine a named profile with a custom host, use `--base-url`, which still applies in that case.